Two requests can touch the same Claude API telemetry destination, an organization's OpenTelemetry export target, at overlapping times. If one of them changes the destination while an update through the beta Update a Telemetry Destination endpoint is still in progress, that update needs a second attempt: fetch the destination's current version first, and send the update again afterward. The API signals this situation with HTTP status 409 and the error type `conflict_error`.